**Q: New to all this. When PR Steward pushes a commit from one of our self-hosted runners, whose git credentials does it use?**

That depends on whether the runner uses Anthropic-managed git. On a self-hosted runner without Anthropic-managed git, PR Steward pushes its commits with the runner's own git credentials.

This is why the branch rules you set up in GitHub need attention: if PR Steward runs in a self-hosted environment, keep the runner's git identity off the ruleset's bypass list. Also note that PR Steward's limits on approvals and merges are described for Anthropic-hosted sessions only.